A real-estate startup moves its neighborhood-research assistant from the Messages API to Claude Managed Agents. The old code limited lookups to a few listing sites and tailored results to the buyer's city through a tool in each request's `tools`. The developer cannot tell where those preferences belong now.

On Claude Managed Agents, web search is on by default in the agent toolset, and that toolset has a `web_search` entry. The domain fields `allowed_domains` and `blocked_domains` are set on this entry. It also accepts `user_location`, the parameter that localizes search results to a user's location.

The startup therefore puts its listing sites in `allowed_domains` and the buyer's location in `user_location` on the toolset's `web_search` entry. One setting from the old code does not carry over: Managed Agents web search comes without `max_uses`.